The developer who maintains a property-listings site, Priya, notices that the count of pages left out of Google's index keeps climbing. Some of those pages were never meant to appear in search, but she cannot tell whether important ones are mixed in. For this the Google Search Console – Automations.app plugin, found in the Claude marketplace on claude.com, offers gsc-page-indexing-triage. The skill interprets the Page indexing report in Search Console, covering both its trends and its exclusions. It reads them by template, which suits a site like Priya's where listing pages, agent profiles and filter pages each follow their own layout. Its stated aim is to distinguish expected exclusions from indexing problems, the separation she needs before deciding what to fix. Like the plugin's other skills, it is read-only.